**Resource links and the client-side MCP helpers**

A resource link is one kind of Model Context Protocol (MCP) value that can break conversion into Claude API types. The Anthropic SDK's client-side MCP helpers, such as Python's `mcp_message` and `mcp_resource_to_content`, can fail on one with `UnsupportedMCPValueError`; the equivalent is `UnsupportedValueError` in Go and `AnthropicInvalidDataException` in Java and C#. The remedy lies with the application: resolve each resource link using its MCP client first, and only then call the conversion function.